If an interactive resume in Claude Code reports that a binding could not be cleared and that the worktree will be re-checked on a later resume, the cause is suppressed transcript writes. Claude Code normally drops a session's link to its git worktree (its separate working directory) by noting the change in the session transcript, for example after the directory was removed. With those writes suppressed, this wording takes the place of the usual report that the link, called the worktree binding, was cleared.